A Flutter developer integrating the Zoom Video SDK has to decide what happens first and what happens last. One recommended order runs through six stages. The SDK is initialized with `InitConfig`, event listeners and app state handlers are registered, and only then is the session joined with a signed token. Audio, video and share flows start next through helpers, the app handles participant/session events and quality telemetry, and it finishes by leaving the session and running cleanup. This order is the Lifecycle Workflow recommended by the Zoom plugin, a partner-built plugin in Anthropic's knowledge-work-plugins repository on GitHub.